A developer running a Claude-powered help-desk triage bot now has a number for how well it routes tickets, and the number is lower than he wants. His plan is to edit the prompt by hand, rerun the script and note the scores in a spreadsheet.

The claude-api skill has a workflow for this stage. Once `/claude-api build-eval` has produced an eval (reviewed inputs, a validated grading method and a runnable script) and a baseline score, `/claude-api hillclimb` is the workflow for hill-climbing on it. Hill-climbing means making changes and using the eval's score to tell whether they helped.

```
/claude-api hillclimb
```

His eval's artifacts are already under `.claude/hillclimb/<flow>/`. This command fits because his goal is a better score on that eval. Cutting spend or response time while quality holds belongs to `/claude-api cost-optimize` and `/claude-api latency-optimize`.